# Tabletop exercise: a client assertion leaks from a Linked billing back end

**Scenario.** A meeting-notes product uses Linked billing (beta), so customers cover its Claude usage through their own Claude organizations. A debug log has exposed two values: the app's client ID and a client assertion. The facilitator asks four questions.

**1. Does the client ID matter?** It is public. It travels on every request to `auth.claude.com`, Anthropic's authorization server, even the redirect that takes a customer to the approval page.

**2. Does the assertion matter?** Yes. A client assertion is the short-lived JWT that the team's identity provider issues to the back end as proof that a request comes from the app. Whoever holds it can use it until it expires.

**3. What limits the exposure?** The assertion's lifetime. It has to fit within the issuer's maximum lifetime, 1 hour by default, and a shorter lifetime closes the window sooner. While reviewing issuance, the team also checks that `aud` exactly equals the **Expected audience** displayed on the **Client authentication** tab once the settings are saved.

**4. Could other workloads obtain acceptable tokens with no leak at all?** Possibly. The app's **Identity provider** is Google Cloud, the issuer that signs the back end's tokens, and `auth.claude.com` accepts any token from it that matches the app's settings. The team narrows the **Subject pattern**, which is compared with `sub`, as far as the back end allows. Claim conditions under **Advanced match options** are the alternative.

**Side question.** An engineer asks about moving to another issuer. AWS and Kubernetes are other examples, and any OpenID Connect provider that isn't listed can become a federation issuer through **Register a new issuer** and **Register**.